You call Claude through `InvokeModel` or `Converse` on Amazon Bedrock and want to adopt a Claude Platform feature whose support you haven't confirmed. The check takes two steps. First, locate the feature in the Features overview and open its page. Second, read what the page says about availability. Bedrock also has a separate `bedrock-mantle` endpoint, so match the exact label: in the Availability section, your endpoint is called Amazon Bedrock (`bedrock-runtime`).